The log line `mcp-proxy listening` is the signal to wait for before a second Compose project for a Claude Enterprise MCP tunnel gets its tunnel client. These commands produce that log. They record the old and new project names as `OLD` and `NEW` and bring up the new project's proxy alone:

```bash
OLD=$(docker compose config | sed -n 's/^name: //p'); NEW=mcp-tunnel-$(date +%s)
docker compose -p "$NEW" up -d mcp-proxy && sleep 5 && docker compose -p "$NEW" logs mcp-proxy
```

Without that line in the output, don't continue. This is the "Start the new proxy" step, the second of five in the no-gap Docker Compose change, and it runs in the deployment directory.